During code review for an animal shelter's adoption chatbot, a teammate flags what looks like a copy-paste slip. The request that sends pet profiles to Claude, one piece per animal, repeats the same word twice on one line, and the reviewer suggests deleting a copy.

Both uses are required by the shape of a custom content document, the document type in Claude API citations where the developer supplies the citable chunks. Inside the `source` object, `content` is first the value of `type`, and then the name of the field that holds the list of content blocks:

```json
"source": {
  "type": "content",
  "content": [
    {"type": "text", "text": "First chunk"},
    {"type": "text", "text": "Second chunk"}
  ]
}
```

The first occurrence tells the Messages API which kind of source this is. The second carries the data, here one text block for each pet. The enclosing `document` block also needs `"citations": {"enabled": true}`.